Inline logging of Claude Code API requests truncates the body at 60 KB by default, so a larger request is cut off. To keep the untruncated request body, set `OTEL_LOG_RAW_API_BODIES=file:<dir>`, which stores it in a file named `<dir>/<uuid>.request.json`. The `claude_code.api_request_body` OpenTelemetry event then leaves out the inline `body` and reports that file's absolute path in the `body_ref` attribute.

```bash
export OTEL_LOG_RAW_API_BODIES=file:/var/tmp/api-bodies
```